**A Claude Managed Agents sandbox with no internet can still leak data**

Code that arrives with a key or token of its own for your server is able to save data there, even from a sandbox pod that has no internet access. Pings that bypass network policies and lookups through cluster DNS are further possible exits, so verify that pings fail and exclude sandboxes from cluster DNS ahead of any real agent work. These cautions apply to self-hosted Claude Managed Agents on Kubernetes under its default egress setting, `egress.mode: closed`.